In the Claude Messages API, `thinking` is the `messages/create` request field that sets whether Claude thinks in thinking blocks. Its `type` has four possible values: `"adaptive"`, `"disabled"`, `"between_tools"` and `"enabled"`. Under `"adaptive"`, known as adaptive thinking, Claude itself determines whether to think and how much. That type can carry two optional fields, `display` and `block_binding`, and the second needs the `thinking-binding-controls-2026-08-01` beta. Support for each type varies by model, and an unsupported type returns a 400 error.

```json
{
  "thinking": {"type": "adaptive", "display": "summarized"}
}
```